**Can I keep sending old repo names to a Claude Tag Bundle after a GitHub rename?**

*Our saved list is a few months old, and I assumed old names would resolve to the new ones.*

The beta Claude Tag API (Claude Enterprise organizations only) generally refuses former names, and the error reflects what changed. A renamed repository produces `400` with `repository_renamed`. A repository transferred to another connected GitHub organization can produce that error too. After a GitHub organization is renamed, its old `owner/*` entry produces `repository_not_available`.

Exceptions exist when something else has since taken the name. A request that succeeds with a former name can grant access to a different repository than the one you meant, so refresh a saved list before sending it.